Yuki maintains a marketing site and notices that Claude Code no longer reaches her analytics tool when she works in that project. Her plan was to delete the connection and set it up from scratch. First she ran `claude mcp list`, which showed:

```
⊘ Disabled for this project (re-enable via /mcp)
```

There is a shorter route. This status marks an MCP (Model Context Protocol) server whose name appears in the project's `disabledMcpServers` list. It reports a configuration decision, which is why `claude mcp get <name>` prints it without connecting to the server.

To restore the tool, Yuki starts a Claude Code session in the project and opens the MCP panel by typing this at the prompt:

```
/mcp
```

She turns the server back on from that panel.